For major enterprise clients with ad budgets exceeding $100M, one Claude-powered platform reached "human-level ROAS when managing multi-million dollar budgets in under 30 days," where ROAS stands for return on ad spend. Anthropic's guide "Building effective AI agents" gives two more numbers for the same system: operational work time down 90% and customer ROAS up 15%. The platform belongs to Advolve, which automates advertising across multiple platforms.